The top level of a Security posture response in Claude Platform's Compliance API is an object with five fields:

- `type`: always `security_posture`.
- `organization_id`: the organization's UUID.
- `evaluated_at`: the RFC 3339 UTC time at which every control was evaluated.
- `comments_status`: whether attestation comments were read.
- `controls`: the organization's security controls.

The response never omits a field. Where there is no value to give, the field is still sent and holds `null`.